Whenever a build breaks, a junior firmware developer opens the log, copies the text into a chat window, and pastes the explanation into a file for his teammates. He would like one terminal command to do all three steps.

Claude Code's non-interactive mode does this. Running `claude` with `-p` (also written `--print`) reads standard input, so data can be piped in, and the response can be redirected out with the shell's `>`:

```bash
cat build-error.txt | claude -p 'concisely explain the root cause of this build error' > output.txt
```

The log reaches Claude through the pipe, and the explanation lands in `output.txt`. He substitutes the name of his own log file for `build-error.txt`. Piped stdin is capped at 10MB. For a larger log, he should leave it in a file and give its path in the prompt.